**Resumable Messages on earlier models**

Resumable Messages are a beta feature that pauses a long assistant turn and returns a token for continuing it. On the Claude API, the supported models are Claude Opus 4.8 and Claude 5 and later. Models earlier than those accept a request that enables the feature, but their pausing is narrow: they can pause only directly after a server tool call or a server tool result.